**New to this. Can Claude actually write and send emails for me with the Spark plugin, or does it only read them?**

It can do both, provided you grant the permissions. Through the Spark plugin, Claude can create new emails, replies and forwards, with attachments or from saved templates. It can send them right away or schedule them for later, and it can share drafts with teammates for review. Two permissions apply. Drafting works only where write access is enabled, and sending drafts works only where send access is enabled. Access levels are set per account in Spark Desktop > Settings > AI Agents.